**Q: Our signup flow now creates a Claude API user profile whenever a customer joins. Will Anthropic attribute their traffic to it from here on?**

Creating the profile isn't enough. Anthropic ties each request to your organization, and the user profile's ID is what lets it tell one customer's traffic apart. You have to send that opaque ID, which Anthropic assigned when you created the profile, on every request you make for that end customer (a customer who uses Claude through your product or platform). Once your code sends the IDs, the next setup step is to check that your end customers' requests do carry a user profile ID.